**Can an app trust a bare number from Claude Opus 5.6?**

Picture an app that asks for a total and stores the single figure that comes back. With effort set to `low` or `medium`, Claude Opus 5.6 will now and then skip steps on a number-only request and get the figure wrong. An app that relies on these answers can have the model calculate first, either in its thinking or with a tool. Anthropic measured a significant drop in errors for very few extra output tokens. The fix is this calculation text in the system prompt:

```text
Before you give a number, work the calculation out step by step, in your thinking or with a tool, even when the user asks for the number only.
```